**Q: We're on Claude Platform on AWS. A colleague says we can clear our old Enterprise Frontier Safeguards bucket's Draining status by deleting the storage destination. Does that work for us?**

That route isn't open on your platform. Deleting the storage destination is the usual way to end **Draining**, the status of a bucket that a workspace once used and none uses now. On Claude Platform on AWS, though, you can't delete a storage destination after a workspace has used it.

So an S3 bucket that you've taken off every Enterprise Frontier Safeguards (EFS, in beta) workspace stays **Draining**. Plan to keep the customer-owned bucket and Anthropic's access to it, and don't remove that access unless your Anthropic account team tells you to.